Consider a command-line tool, a phone app, or a desktop program that ships without a server behind it and needs to support signing in with Claude, a beta feature. Its requests carry neither a client secret nor a signed JWT, so there is no client authentication to configure. In the Claude Console, the client type that matches this case is the public client.